Athena Intelligence deployed three things at a Fortune 500 company in four weeks: a custom workflow solution, multi-department KPI (key performance indicator) dashboards and a CEO productivity agent. According to Anthropic's case study, the company's legal, HR and finance teams had invested millions in competing platforms, and Athena replaced one that had required 12+ months of implementation. The CEO productivity agent produces a daily executive briefing by pulling simultaneously from email, calendar, CRM and financial reporting systems.